A dropdown that sorts Claude models into families needs a dependable grouping key, plus a fallback for models with no family and for families that don't exist yet. The model's `id` is the wrong place to derive that key. The Models API supplies it directly: `opus` for both Claude Opus 4.6 and Claude Opus 4.5, and `null` when a model has no line. The set of values isn't fixed, since Anthropic might introduce additional lines. The field that carries the key is `line`.